**Sign-in codes in the built-in browser stay off**

An office manager uses the built-in browser in Claude Desktop with a supplier portal that asks for a one-time code at login. The feature for such codes isn't available to her, and her administrator can't see why. Their organization uses the Enterprise Admin Console.

The managed key involved is `builtinBrowserSignInCodesEnabled`. From Claude Desktop v20.24353.0 (2027-01-05), in organizations with the Enterprise Admin Console, this key followed the **One-time sign-in codes** switch. That switch is off until an administrator turns it on, which explains the symptom.

To fix it, the administrator opens **Organization settings > Desktop 3P > Capabilities** and turns on **One-time sign-in codes**. The change was reported for organizations with the Enterprise Admin Console, so an administrator elsewhere should confirm that condition before looking for the switch.